Someone without a lawyer who needs patent advice can begin with the referral service run by the legal profession's regulator and should request registered patent counsel specifically. In the US that means the state bar; in England & Wales, the SRA or Bar Standards Board; in Scotland, Northern Ireland, Ireland, Canada or Australia, the Law Society; and elsewhere, the jurisdiction's equivalent body. Anthropic's claude-for-legal ip-legal plugin gives this advice to non-lawyer users through its `/ip-legal:fto-triage` skill, which takes a first look at patents that might block a product.